**Can I decide retention eligibility per endpoint? My plan was to mark `/v1/messages` as "all clear" in our review spreadsheet and move on.**

Track it per feature, because one row for the endpoint hides real differences. Standard Claude Messages API calls that generate responses are eligible for zero data retention (both Legacy ZDR and Enterprise Frontier Safeguards, or EFS ZDR, which is in beta) and for HIPAA readiness. Features that share `/v1/messages` have their own status:

| Request uses | ZDR (Legacy and EFS) | HIPAA |
|---|---|---|
| Standard call | Yes | Yes |
| `code_execution` tool | No | No |
| `thread` | No | No |
| `context_management` (context editing) | Yes | No |

These ratings apply where Anthropic is the data processor. On Amazon Bedrock and Google-managed Claude Models on Google Cloud, the cloud provider's policies apply.